**Mid-conversation system messages: Claude API versus Amazon Bedrock**

A mid-conversation system message is a message with the `system` role added to the `messages` array, used instead of changing the top-level system field. Some Claude models support it on Anthropic's Claude API. The feature isn't available on Amazon Bedrock. There, system instructions are set through the top-level `system` parameter on each `converse` call, as in this Python request:

```python
response = client.converse(
    modelId=model_id, 
    messages=messages, 
    system=[{"text": system_prompt}]
)
```